**`remoteFileDownloads` in the Enterprise Admin Console**

The Enterprise Admin Console can set `remoteFileDownloads`, the key that Claude Desktop 5.1231.0 or later uses to choose which files users may download from an SSH host or a WSL Code session. The console's value applies with one exception. If the device has a profile or policy that consists only of app-behavior keys and holds `remoteFileDownloads`, the value in that profile or policy wins. Inference provider keys and bootstrap keys aren't app-behavior keys, so a profile that contains one of them doesn't trigger this exception.